**A tagged chat that isn't in any project**

Someone tags a chat but never runs it inside a project. In a Usage and Cost Analytics API report grouped by both project and project tag, that tag doesn't give the usage a project. The same destination collects part of what every claude.ai Research run costs (while the messages of the chat itself stay with its project) and usage from products that record no project. All of it lands in rows with no project ID. These reports are in beta, with the header `analytics-usage-cost-2026-08-24`.